Just-in-time (JIT) provisioning creates a person's account the first time they sign in. It is available on both the Claude Team plan and the Claude Enterprise plan. The two plans also both include single sign-on (SSO) and domain verification, so none of these three features is limited to Enterprise.